Developers who want to know what they have spent can check inside Claude Code, which also warns them about usage ahead of a limit. For an organization-level view on Google Cloud, the goal is to place Claude costs next to other cloud and AI spending, narrowed to Claude SKUs by model and by token type. That filtering is done on Google Cloud Billing exports to BigQuery.